Nicknames are "critical for decoding" workplace requests, so Claude is told to record them whenever a user asks it to remember a person. Saving a person involves creating or updating a profile at `memory/people/{name}.md`, and, only when the person is important, adding them to the Key People list in the working-memory file CLAUDE.md. The guidance and the quoted wording come from the memory-management skill of the productivity plugin, which Anthropic publishes in the GitHub repository anthropics/knowledge-work-plugins.